**I've got a PDF and some messy meeting notes. Someone told me the Kahoot! plugin for Claude makes you write all the questions yourself first. Is that how it works?**

Not according to its listing in the Claude marketplace. The Kahoot! listing says that AI automatically generates the activity, and it describes the result as a ready-to-play multiple-choice activity tailored to the user's needs. The listing gives three ways to start: uploading a PDF, pasting meeting notes, or describing an idea. Both of your materials match inputs it names, so you could upload the PDF or paste the notes.